Renzo runs the back office of a small freight brokerage and has built an assistant on Claude Managed Agents to reconcile carrier invoices. He wants it to do that job alone and never hand pieces of it to other agents.

The beta Agents API has a setting for this, `BetaManagedAgentsMultiagentSubagentsParams`, the multiagent subagents setting. It decides whether an agent can spawn session threads, each of which runs either a saved agent or one that the agent defines on the spot. There are two forms. With `type: "enabled"` the agent can spawn session threads, and with `type: "disabled"` it cannot.

Renzo picks the disabled form, which has no field besides its type:

```json
{"type": "disabled"}
```

If he later wants the assistant to delegate, he switches the value to `"enabled"`.